**A timestamp that should not drive your timers**

A client for programmatic tool calling on the Claude API has two clocks to respect: about 4 minutes for a pending tool call, and 30 days from creation for the code execution container. One timestamp in the response looks as if it might cover either, and it covers neither. Answering a paused call just before that moment is too late, since the call has already timed out. Discarding the container at that moment is too early, since the value is shorter than the 30-day limit and rolls forward. The timestamp is `expires_at` in the `container` field.